Changing the speed setting on a Claude Messages API request does not change whether zero data retention (ZDR) applies to it. The faster option is the same endpoint with quicker inference, so ZDR holds at fast speed just as it does at standard speed, subject to the restrictions for Covered Models. This makes fast mode, the Claude Platform feature for higher output tokens per second, ZDR eligible.